Logging only the status code of a rate-limited Claude API call discards useful detail. The 429 response has headers showing what the caller is allowed and how much of that allowance is still unused. The allowed amounts appear in headers matching the pattern `anthropic-ratelimit-*-limit`, and the unused quota appears in those matching `anthropic-ratelimit-*-remaining`. Reading the two side by side shows how the remaining quota compares with each limit.